At a Claude Enterprise group with a parent and several child organizations, a platform engineer named Oskar is handed a key that has no organization of its own. He is adapting a teammate's snippet for fetching a plugin marketplace, and the snippet has nothing after the marketplace ID in the URL.

He has to add something. On the Claude API's Get Plugin Marketplace endpoint (`GET /v1/organizations/plugin_marketplaces/{marketplace_id}`, part of the Plugins API), the `organization_id` query parameter is listed as optional, but a key without its own organization must pass it on every call. The parameter identifies the organization to read, as a UUID or an `org_`-prefixed ID:

```bash
curl "https://api.anthropic.com/v1/organizations/plugin_marketplaces/$MARKETPLACE_ID?organization_id=$ORG_ID" \
    -H 'anthropic-version: 2026-10-21' \
    -H "Authorization: Bearer $ANTHROPIC_API_KEY"
```

Oskar's requests count against the parent organization's limit of 300 requests per minute.